Holding `roles/claude.viewer`, the Google Cloud IAM role named Claude Viewer, is enough to see which credentials a vault contains on Claude Models on Google Cloud (Anthropic managed). The role includes `vaults.get`, and that permission covers both `GET /v1/vaults/{vault_id}/credentials` for the list and `GET /v1/vaults/{vault_id}/credentials/{credential_id}` for a single entry. Neither response reveals secrets, because the platform never returns a credential's secret fields.